**How to prepare a Google Cloud project for Claude Code (Google managed)**

On Claude Models on Google Cloud (Google managed), nobody can call Claude from a project until two things are true: the Agent Platform API is on, and a Claude model is enabled. Agent Platform is the part of Google Cloud formerly named Vertex AI. This preparation is done once per project, usually by an admin.

**Before you start.** The Claude Code setup calls for a Google Cloud project with billing on, that project's ID, the gcloud CLI (Google Cloud's command-line tool), and an installed copy of Claude Code.

**Step 1: Turn on the Agent Platform API.** Point gcloud at the project, then enable the service. Substitute your project ID for `YOUR-PROJECT-ID`.

```bash
gcloud config set project YOUR-PROJECT-ID
gcloud services enable aiplatform.googleapis.com
```

**Step 2: Check your role.** Enabling a model requires the Consumer Procurement Entitlement Manager role in Identity and Access Management (IAM). The role's ID is `roles/consumerprocurement.entitlementManager`, and the person who clicks Enable must hold it.

**Step 3: Enable models in Model Garden.** Model Garden is the part of the Google Cloud console where each model has a card. Open the card for every Claude model you plan to use and click Enable.

Plan on two models for a default Claude Code setup. When no model is pinned, Claude Code takes `claude-opus-5-5` as its primary model and runs background tasks on its default Claude Sonnet model. Enable both.

After these steps the project is ready, and each person still has to give their own account access.